**Q: We have a Claude Enterprise MCP tunnel that's been running happily, and we're now moving it behind our HTTP forward proxy. The network team wants to block direct egress to Anthropic on the same day. Any reason to push back?**

Yes, ask them to wait. For a stack that is already running, the direct route to Anthropic has to stay open until you have confirmed that the tunnel client goes through the forward proxy. You confirm it with the tunnel client's `doctor` command, which shows how the client connects to Anthropic. On Helm, run it on each gateway pod.

A client that never received the proxy's address is still using the direct route, so closing it early drops that client's connection. Apply the change, get a passing `doctor` check, and only then close the route.